**Q: Which fields tie a Claude Code agent proxy token exchange back to a session and credential?**

A `ccr_agent_proxy_anthropic_oidc_token_exchanged` activity, returned by the Compliance API's `GET /v1/compliance/activities`, carries five identifying fields:

- `credential_id`: the credential row the exchange ran for, e.g. "apc_01HX...".
- `profile_id`: the agent proxy profile that credential belongs to, e.g. "capp_01HX...".
- `session_id`: the Claude Code session whose request triggered the exchange.
- `target`: the credential's configured target, e.g. "aws" or "gcp".
- `agent_id`: the Claude Code agent that owns the session, e.g. "cagt_01HX...".

Two details affect parsing. The `session_id` can look like "cse_01HX..." or "session_01HX...", whichever tagged form the session's credential presented, so accept both. The `agent_id` is empty when the session is not owned by an agent.